Each `agent.custom_tool_use` event in Claude Managed Agents (beta) is a custom tool call, and your client should answer it on arrival. Waiting for the session to go idle first is the wrong trigger when the agent uses workflow runs, which execute programs it wrote to run many agents in separate threads. One of a run's threads can be waiting on your client while the session's status is still `running`. Answering includes checking permission, since only allowed calls should be run.